Devon, a DevOps engineer and admin of his company's Claude Console organization, is automating onboarding. His script invites people and creates workspaces using a key that begins with `sk-ant-admin01-`. Next he wants it to create a non-human identity for the CI pipeline, and the key doesn't cover that step.

The key is an Admin API key, created in Claude Console → Settings → Admin keys. It covers everything in the Admin API except service accounts and workload identity federation. A service account, an identity for automation, is exactly what Devon needs.

For that work he should choose an OAuth token with the `org:admin` scope:

```
ant auth login --profile admin --scope org:admin
```

In Python, `anthropic.Anthropic(profile="admin")` then loads the stored token. Only organization admins can create either credential. The Admin API key still suits scripts that never touch service accounts or workload identity federation.